`page` is an optional string parameter of the Claude Code Analytics API, an Admin API endpoint. It does not take a page number. Its value is an opaque cursor token, meaning a string that the client passes back as received, and it comes from the `next_page` field of the previous response. A follow-up request that uses a cursor looks like this:

```bash
curl "https://api.anthropic.com/v1/organizations/usage_report/claude_code?\
starting_at=2025-09-08&\
page=page_MjAyNS0wNS0xNFQwMDowMDowMFo=" \
  -H "anthropic-version: 2026-10-21" \
  -H "x-api-key: $ANTHROPIC_ADMIN_KEY"
```